**We're an Anthropic API customer. If a government wants data about our account, does Anthropic deal with the request without us, or do we hear about it?**

When a government seeks data on an API customer or an enterprise customer, Anthropic will generally ask the requester to contact that customer in the first instance. In your case, that means Anthropic's usual first step is to point the agency to your company.

This is what Anthropic generally does, not a guarantee for every request. It is part of Anthropic's broader notice policy, under which users are told when their data is requested unless Anthropic believes it is legally prohibited or a rare exception applies, such as an emergency or a child at risk of harm.